**I copied the event names from my session stream code into my webhook handler, and the check for `session.status_idle` never matches. Aren't the names the same?**

Not all of them. In Claude Managed Agents (beta), some session webhook events are named differently from their counterparts on the session's SSE event stream. Two examples:

| Event stream | Webhook |
| --- | --- |
| `session.status_idle` | `session.status_idled` |
| `session.status_running` | `session.status_run_started` |

Your webhook handler should therefore match `session.status_idled`, with the trailing "d", to learn that the agent is awaiting input, and `session.status_run_started` to learn that the session moved to `running`. The code that reads the event stream keeps using the stream's names.